**One platform for email testing and email delivery**

Testing emails in a sandbox and delivering them are two separate services, and one platform in the Claude marketplace is described as offering both. Developers and teams are its stated audience, and its stated purpose is to help them test, debug and deliver email safely. That description comes from the platform's own plugin listing on claude.com, which calls it comprehensive. The platform is Mailtrap.io.